**A collector that is registered but not ready for traces**

Tomás runs observability for a logistics company. His new trace backend won't be ready for a few weeks, and he has been keeping its URL and size limit in a text file so that he can register everything later.

He doesn't need the file. A telemetry destination in the Claude API (beta) is a registered OpenTelemetry endpoint, and its boolean `traces.enabled` says whether it receives traces. When `traces.enabled` is false, the destination keeps its other settings, so the configuration stays stored while no traces arrive.

Tomás can send this body to `POST /v1/organizations/telemetry_destinations`:

```json
{
  "endpoint_url": "https://gateway.example.com",
  "workspaces": {"type": "all"},
  "traces": {"enabled": false, "max_content_bytes": 4096}
}
```

The field defaults to true on create and cannot be null. It is separate from the destination's `state`, which starts as `enabled`.